**VPC Service Controls and service account grants for BigQuery behind the Agent Proxy**

VPC Service Controls limits where data can go, so use it against exports and writes outside your projects when Claude Code sessions behind the self-hosted Agent Proxy (public beta) run BigQuery jobs with a Google Cloud service account key. It is needed because read-only roles such as BigQuery Data Viewer still allow exports. Grant the service account access per dataset and per bucket, with write access only where sessions must write. If sessions don't need jobs or queries, don't grant BigQuery Job User or another role that can create jobs.